**Q: Can I skip containers for my self-hosted Claude Managed Agents worker? My understanding is that `AgentToolContext` is the sandbox.**

It isn't one. `AgentToolContext` is the execution context for tool calls in a self-hosted worker (Managed Agents, beta). It defines the working directory, defines the path policy, and can download the session's skills.

The path policy is a guardrail that applies only to the file tools: `read`, `write`, `edit`, `glob` and `grep`. The `bash` tool is not constrained by it, so a shell command can go to paths that the file tools would refuse. Don't count the context as isolation.

`EnvironmentWorker` manages the context automatically. You set one up yourself when you build the tool list for the session tool runner, `client.beta.sessions.events.tool_runner()` in Python.